**Just added Bondery to Claude. Where do I start?**

Start with the onboarding skill. It is one of the six skills in the Bondery plugin, a personal relationship manager (PRM) from the Claude marketplace, and its job is to introduce Bondery and the skills a person can use. It is meant to run in two situations: right after the plugin is installed, and whenever the user asks what Bondery is or what it can do. The skills it can introduce alongside itself are catch-up, get-to-know, reach-out, remember and share-person.